Work that should keep moving after your laptop is shut, and that you can monitor or redirect from a phone, is what Claude Code Projects (public beta on Pro, Max, Ultra, Team, and Enterprise) provides. Tasks run side by side as cloud sessions, and it is the cloud ones that carry on once the lid is closed. The exception to running in the cloud is a task you let Claude run on your own computer. Each of these parallel workers is called a thread.